Two pools of machines do the hands-on work for a land-surveying firm's agent: one converts drone scans and the other formats client reports. The developer set them up as separate environments and hopes that one secret can serve both pools.

In self-hosted Claude Managed Agents, where you host both the service and the sandboxes, the credential for these machines is the environment key, and its scope is one environment. It authenticates that environment's work queue and that environment's sessions. It is held by workers, the programs that poll your server for work and run the agent's shell and file tools; a worker is an `ant beta:worker` command or an SDK worker.

The firm therefore has two keys. The admin CLI, `cma-server-admin`, creates environments and their environment keys. The scan workers get the scan environment's key, and the report workers get the other.